**Skillfully and Anthropic as public benefit corporations**

Skillfully is a public benefit corporation dedicated to creating a more meritocratic job market, and its second reason for choosing Claude to power its job simulations was that Anthropic shares that corporate form. CEO Brett Waikart said in Anthropic's case study: "It's not a small thing that Anthropic is also a public benefit corporation. We focus on human-centric hiring, they focus on human-centric AI."